**Which Claude Code setups can reach cloud sessions from the CLI**

If your Claude Code installation is set up for a third-party provider, including Amazon Bedrock or Google Cloud's Agent Platform, you can't start or message cloud sessions with the CLI flag. A setup that uses an LLM gateway purely through `ANTHROPIC_BASE_URL` passes the provider check, although signing in with `claude auth login` remains necessary. Beyond the provider, two more conditions apply: you need a claude.ai account, and the organization policy `allow_remote_sessions` has to be turned on. The flag governed by these rules is `--cloud`.